Update Session Resource (Claude API, Managed Agents beta) answers a successful token rotation with status 200. In the example response for a GitHub repository, the body describes the resource through `id`, timestamps, `mount_path`, `type`, `url` and `checkout`, and contains no authorization token.

```json
{
  "id": "sesrsc_011CZkZCKr6eXym1gWMPdQiu",
  "created_at": "2026-03-15T10:00:00Z",
  "mount_path": "/workspace/example-repo",
  "type": "github_repository",
  "updated_at": "2026-03-15T10:00:00Z",
  "url": "https://github.com/example-org/example-repo",
  "checkout": {
    "name": "main",
    "type": "branch"
  }
}
```